An old shell profile on Nadia's machine tacks a bracketed tag onto her Opus deployment name, a habit from when she needed more room for a large banking codebase. She wonders whether the tag still matters.

That tag is the `[1m]` suffix, which asks for the 1M token context window. In Claude Code on Microsoft Foundry, Fable models, Sonnet 5 and later, Haiku 5.5, and Opus 4.7 and later run with the 1M window by default. For these models the suffix can be left off a deployment name that Claude Code can match to its model:

```bash
export ANTHROPIC_DEFAULT_OPUS_MODEL='claude-opus-4-8'
```

Her Claude Code version decides whether removal is safe. Before v2.1.287, the Fable models and Opus 4.7 and later needed the `[1m]` suffix on Microsoft Foundry and ran with a 200K window by default without it.